Too much delegation in a Claude Fable 5.2 test run is a reason to inspect your own files. Somewhere in a skill, an agent file, or the system prompt, a line may be telling the model to hand tasks off. Reading these files belongs before the migration to Claude Fable 5.2, and any such line that is no longer needed should go once over-delegation shows up. The lines to search for are standing instructions to delegate.